This `kubectl` command creates the ConfigMap that gives a Kubernetes install of self-hosted Claude Managed Agents your private certificate authority's certificate:

```bash
kubectl -n cma-server create configmap cma-trusted-ca --from-file=ca.pem
```

Run it when `server.trustedCA.configMapName` has no value yet, and set that value to `cma-trusted-ca` in the server values file. Where the value is set already, skip the command and add the certificate to the `ca.pem` of the ConfigMap it names. The certificate is needed for Model Context Protocol (MCP) hosts signed by that authority.